Ahead of tax season, an accounting-software vendor runs a script that raises one Claude workspace's throughput caps and then checks the reply to confirm which category of limit was changed. On API version `2026-10-21` the check finds nothing and reports a failure.

The Admin API moved that value. Rate-limit responses no longer have a top-level `group_type` field; the same information is nested at `group.type`. This holds when listing organization rate limits, when listing workspace rate limits, and in the response to setting a workspace's rate limits, which is the reply this script inspects.

```python
# Before
kind = limit["group_type"]

# After
kind = limit["group"]["type"]
```

Requests are a separate matter. The rate-limit list endpoints still accept the `group_type` query parameter as they did, so any listing call that filters by it stays as written.